Two brothers share an office. One runs a landscaping firm and wants to pay somebody to keep his books, while the other translates documents from Portuguese and is hunting for his next assignment. They ask whether a single Claude add-on could be of use to both of them.

It can, because the Upwork plugin for Claude serves both sides of the arrangement. A client, meaning the person who does the hiring, uses it to search and hire talent, post jobs and manage contracts. A freelancer, the person offering services, uses it to find work, submit proposals and track jobs. The landscaper is therefore a client who can post the bookkeeping job and manage the contract that follows. His brother is a freelancer who can look for translation work, send proposals and keep track of his jobs.